A Claude Code session can start with no error while none of the plugins kept under a marketplace's `plugins/` directory are present. This silent failure happens when the path passed to `--plugin-dir`, the flag for loading a plugin in a single session, is the root of the marketplace. Claude Code doesn't read `marketplace.json` through that flag. There are two ways out: add the marketplace, or change the path so it names one plugin's root, which is the directory containing `.claude-plugin/plugin.json` and component folders like `skills/`.